Much of what belongs in a product requirements document (PRD) starts out in the product manager's head: what the problem is, who experiences it, which constraints apply and what metrics show success. Claude Cowork can pull those details out through questions and hold off on drafting until it has them. The instruction that asks for this is "Interview me first", placed in the prompt, which replaces the blank page with a guided conversation.